**Wouldn't fewer required fields make my schema easier for Claude to handle?**

*Claude Opus 5 rejected my request as too complex, so my instinct was to loosen things and shrink the `required` list.*

That moves in the wrong direction. Structured outputs compiles your schema into a grammar, and on Claude Opus 5 and the other earlier models (versions 5.5 or lower, plus Claude Mythos Preview), every optional parameter roughly doubles a portion of that grammar's state space. When you see `Schema is too complex for compilation.`, or when you hit the limit of 24 optional parameters per request, add parameters to `required` where possible. A parameter that always has a reasonable default is a good candidate: consider requiring it and having Claude write the default value explicitly.